The built-in `claude-api` skill in Claude Code became much cheaper to load in version 2.1.234 (August 17, 2026). Its context cost fell from roughly 200k+ tokens to roughly 25k tokens. The saving came from a change in how the skill handled its reference docs, which it began loading on demand.